`label_name` is an optional field on an entry in `purview_sensitivity_labels.labels`, where Anthropic's Compliance API lists a file's Microsoft Purview sensitivity labels (beta, Claude Enterprise organizations). It holds the label name stored in the file. File metadata and chat messages can return it, while the Activity Feed doesn't. Files uploaded before December 9, 2026, have no `label_name`, and some newer files don't store one.